It's a week of staff changes for Amara, an IT administrator: one person has left, a new team needs its own group and permissions, and an account is required for a service rather than a human. All of it concerns the company's Tines 3B tenant.

The Tines 3B connector lets Claude administer that tenant by managing users, roles, and service accounts. Its tools include:

- `create_role` and `delete_role`
- `create_user_group` and `delete_user_group`
- `deactivate_user`
- `create_service_account`
- `create_service_account_federation` and `delete_service_account_federation`
- `delete_oidc_provider`

Amara signs in with her own 3B account, so Claude acts with her permissions. She can ask it to deactivate the departed user, create the group and role, and set up the service account. Actions that change or delete data are flagged, so Claude asks her first.